The tfcompat check in the anthropics/terraform-provider-anthropic repository fails when the head build of the Anthropic Terraform provider rejects, replaces, or changes something that the base build did not. Here the base is the provider built from the branch a change targets, and the head is the provider built with the change. The comparison comes from running Terraform's validate and plan on the same configurations under each build.